**Evaluation results in "Content policy enforcement with Claude"**

The Claude Cookbook guide "Content policy enforcement with Claude" tests its moderation pipeline, where Claude compiles policy into rules and extracts fields for a model-free rule engine, against labeled samples. Its committed full run scored 22/22 decisions correct (100%). By domain, that was 10/10 for `ad_creatives` (advertisements), 6/6 for `product_listings` (third-party marketplace listings) and 6/6 for `ugc` (community comments and reviews). Every sample, brand and policy behind those numbers is synthetic, and the rules being tested are illustrations, not compliance guidance.